The head of government affairs at a retailer hears that a regulator is exploring a topic but has required nothing yet. She wants to know whether the company should speak up, by when, and who decides.

For an ANPR (advance notice of proposed rulemaking) or RFI (request for information), the `policy-diff` skill in Anthropic's claude-for-legal regulatory-legal plugin has Claude write a pre-positioning analysis covering three things. It names the policies that will likely need to change once a final rule issues, not today. It flags whether any of the notice's issue areas intersect with the company's practice in a way that warrants a comment letter. It notes the comment deadline and the team's comment-decision owner.

That owner is read from the plugin's configuration file:

```
~/.claude/plugins/config/claude-for-legal/regulatory-legal/CLAUDE.md
```

No full diff is run, since these pre-rule documents impose no requirements to compare.